A new sub-investigator rates a participant's reaction as mild and assumes it cannot count as a serious event, even though the reaction required a hospital admission. The clinical-trial-protocol skill in Anthropic's life-sciences repository warns against this mistake in protocol subsection 8.3.3.1: "Severity (Grade) ≠ Seriousness (SAE)." Severity is the grade from 1 (mild) to 5 (death) under CTCAE v5.0, the Common Terminology Criteria for Adverse Events. Seriousness is a separate question: whether the event meets any one criterion for a serious adverse event (SAE), and new or prolonged hospitalization is one of those criteria. The skill's own example matches the sub-investigator's case: a Grade 1 reaction requiring hospitalization is an SAE. The event is therefore Grade 1 in severity and also serious.